**Untagged `chan_` usage after upgrading a classic project**

Usage under a `chan_` project ID can show no tag value even though the classic `claude_proj_` project it came from was tagged. That happens when the upgrade that created the `chan_` project didn't copy the tags: anything used before someone sets a tag on the `chan_` ID has no value for it. When tags were carried over, the two IDs report under one shared value, and they stay together until either ID's tag changes. This is how Claude Platform's Usage and Cost Analytics API treats upgraded projects in its beta project tag reports (`analytics-usage-cost-2026-08-24`).